**Q: curl one-liner for reading a linked org's enforced settings via the Compliance API?**

Send a GET request to the organization's `settings` path, with a Compliance Access Key in the `x-api-key` header:

```bash
curl --fail-with-body -sS \
  "https://api.anthropic.com/v1/compliance/organizations/{org_uuid}/settings" \
  -H "x-api-key: $ANTHROPIC_COMPLIANCE_ACCESS_KEY" \
  -H "anthropic-version: 2026-10-21"
```

Replace `{org_uuid}` with the `uuid` of a linked organization, such as `5a1b2c3d-4e5f-6789-abcd-ef0123456789`, which you can get from `GET /v1/compliance/organizations`. The parent organization is not a valid target. The key must be a Compliance Access Key (`sk-ant-api01-...`) with the `read:compliance_org_data` scope. An Admin API key (`sk-ant-admin01-...`) is not accepted and returns 403 Forbidden.